**Ending ZDR for an account: which comes first, the notice or the switch?**

*New to this:* I inherited a Claude API integration where some end customers applied to Anthropic and were approved for zero data retention (ZDR). We've decided to stop offering it to one of them. Can I change the routing tonight and let them know next week?

*Answer:* Reverse that order. Tell the end customer first, and only then change where their traffic goes. Your setup separates traffic into two workspaces: one with ZDR for approved end customers, and one with 30-day retention for all others. After the customer has been told, move their requests out of the ZDR workspace and into the workspace with 30-day retention.